**Looking up support before turning off up-front thinking**

An application that switches among several Claude models can ask the Claude API which of them allow up-front thinking to be turned off. The answer comes from the Models API, through either of these calls:

```
GET /v1/models
GET /v1/models/{model_id}
```

In the response, read `capabilities.thinking.types.between_tools`, which Anthropic added on October 15, 2026. It tells you whether that model accepts the setting `thinking: {type: "between_tools"}`.